**My plan was to skip the bucket entirely, since I read that customer-owned storage is optional for EFS on Claude Platform. Does that plan work?**

It doesn't, because "optional" applies to only part of the data. On Claude Platform, Enterprise Frontier Safeguards (EFS, in beta) requires customer-owned storage, a bucket in your own cloud account, for Sealed Safety Data. That category holds prompts, responses, and model reasoning encrypted in Anthropic's format.

Your choice covers Transcripts (readable copies of a prompt and response) and Safety Cases (which your team reviews). On Claude Platform you can decide whether those go to your bucket. The option is specific to Claude Platform: on Claude Platform on AWS and on Claude Models on Google Cloud (Anthropic managed), EFS requires your bucket for Transcripts and Safety Cases too.